Changing only the model name in older thinking code can break it. The Python SDK argument below sets a manual budget, and the Claude API answers it with a 400 error on Claude 4.7 and every later model:

```python
thinking={"type": "enabled", "budget_tokens": 10000}
```

The fix is to switch from extended thinking to adaptive thinking, `{"type": "adaptive"}`, and drop the budget. The rejected field is `budget_tokens`, which Java and PHP developers know as `budgetTokens` and C# and Go developers as `BudgetTokens`.